**Q: What UK tax preparation work does the Dext connector for Claude cover?**

Its Claude marketplace listing names four things under UK tax prep. The Dext connector provides VAT return summaries with tax-code breakdowns, and it gives Corporation Tax estimates for an accounting period. It also runs P11D requirement checks and identifies assets eligible for Annual Investment Allowance. This is preparation only: the connector is read-only, and the listing states that it does not file returns or post journals. The Corporation Tax figure is described as an estimate. Dext is a bookkeeping automation platform, and using the connector requires a Dext practice account.